**Q: Our Convex app is growing and I'd like advice on handling that. What scaling topics can I ask about through the Convex connector in Claude?**

The tool for this is `get_convex_scaling_guidance`, one of four tools in the Convex connector listed in the Claude marketplace. Its guidance spans six areas: indexes, pagination, realtime queries, workflows, storage and multi-tenant architecture. What you receive is official Convex guidance in the form of instructions and reference material. The connector's tools do not inspect customer databases, so `get_convex_scaling_guidance` does not examine your data to produce its advice, and it does not modify your project or deploy your application either.